Advancing someone in the Model Context Protocol (MCP) project before the minimum time has passed is possible only as an exception, and two things must be in place. Core Maintainer approval has to be given explicitly, and the rationale has to be documented. This rule for waiving minimum advancement timelines belongs to SEP-2148, the MCP Contributor Ladder, a Process SEP created on 2026-01-15.